`project_id`, used as a filter on List User Activity in the Claude Enterprise Analytics API, was affected by the project fix scheduled for November 24, 2026. With the filter, `message_count` and `distinct_conversation_count` could be higher, `last_activity_date` could be later, and more users could appear. Without it, some of the newly counted messages fall under `chat_cowork_unified_metrics.sessions.message_count`. A user's chat `message_count` could therefore be larger in the filtered result. The fix applied to data for November 20, 2026 (UTC) and later.